**Getting a 403 when listing Claude Tag Slack channels. How do I tell which kind of 403 it is?**

Read `error.details.error_code` in the response body. For the List Slack Channels endpoint, `GET /v1/organizations/claude_tag/slack_channels` in the Claude API's beta Claude Tag organization API, four codes are documented, and all of them arrive with HTTP status 403:

- `api_key_scope_missing`
- `claude_tag_writes_not_enabled`
- `compliance_configuration_restricted`
- `organization_level_scoped_api_key_required`

Because they share one status, branch on the code rather than on the 403 alone. Your error handling should also keep a fallback path, since this method, like any other, can return the API's general HTTP errors too.